A help desk coordinator at a chain of fitness studios has a backlog: new member complaints need logging, some open cases need fresh details, and several have no owner yet. She wonders whether an AI assistant can make these changes or can only look things up.

The Zoho Desk MCP connector, listed on the Claude marketplace, does more than read. It can create, update, assign, and manage support tickets and related records, on one condition: it must have the required permissions. With those permissions in place, she could ask in natural language for a new ticket to be opened, an existing one updated, or a ticket assigned to a colleague. These write actions depend on the permissions being granted, so she checks them first.